**A teammate who has since left used Connect workload for our federation setup, and nothing is in version control. Should my new config just define it all again?**

Don't recreate it. Issuers, service accounts, and rules made with the Claude Console's **Connect workload** wizard can be listed through the Workload Identity Federation (WIF) endpoints of the Admin API. Find their IDs, then import them into your infrastructure-as-code state. In the Python SDK:

```python
import anthropic

client = anthropic.Anthropic()

for sa in client.organization.service_accounts.list(limit=20):
    print(f"{sa.id}: {sa.name}")

for issuer in client.organization.federation.issuers.list(limit=20):
    print(f"{issuer.id}: {issuer.name}")
```

Service account IDs start with `svac_` and issuer IDs with `fdis_`. Rules (`fdrl_...`) are listed with `client.organization.federation.rules.list`. All of these calls require an OAuth token with the `org:admin` scope.